`anthropic-version` must accompany each user-management request to the Admin API, whether the call concerns Claude Enterprise members, invites, groups or custom roles. Who sets it depends on how the request is made. The SDK and the `ant` CLI attach it for you, along with the API key. A cURL request has to include it explicitly, next to the key in `x-api-key`.